**Seeing which files exist in the Claude API**

When an application wants a listing of files rather than details about a single one, it sends a `GET` request to the bare `/v1/files` path of the Claude API.

```http
GET /v1/files
```

Appending a file ID, as in `/v1/files/{file_id}`, would instead request one file's metadata. The listing request without an ID is the beta Files API operation named List Files.